A cache write on Claude Opus 4.6 is priced above ordinary input. With prompt caching, a 5-minute cache write costs $6.25 per million tokens and a 1-hour cache write costs $10 per million tokens, while base input costs $5 per million. A cache read goes the other way, at $0.50 per million tokens. That read price is specific to Claude Opus 4.6, because cache read pricing differs by model.